A platform engineer named Tomás expected Claude to open pull requests without any GitHub token in his runner image. His base image, inherited from a CI pipeline, happens to ship the GitHub CLI.

That installed CLI changes what sessions get. In a Claude Code self-hosted environment (public beta, Team and Enterprise plans), when `gh` is on the `PATH` that Claude Code starts with, the session has that `gh` and no built-in `gh`.

The built-in `gh` is for runners that use Anthropic-managed git, where Anthropic supplies the GitHub credential on its side. To use it, Tomás leaves the GitHub CLI out of the image. It requires Claude Code v2.1.287 or later, supports only `gh api`, and is absent when the session environment sets `CLAUDE_CODE_DISABLE_NONESSENTIAL_TRAFFIC`. Anthropic decides per session whether to serve it. This command opens a pull request:

```bash
gh api repos/{owner}/{repo}/pulls -f title='Fix' -f head='my-branch' -f base='main'
```